Before removing a Slack channel rule, workspace administrator Elena wants to learn whether sessions got their credentials because of that rule or through some broader assignment.

The Compliance API's `ccr_agent_proxy_anthropic_oidc_token_minted` activities (`GET /v1/compliance/activities`), which record Claude Code agent proxy identity tokens, have a `grant_source` field saying what allowed the session to use the credential's profile:

- "profile_binding": a binding of the profile covers the session, such as one to its organization or agent. It is reported even when a rule also applies.
- "bundle_attach_rule": a rule attached the profile to the session's Slack channel.
- "unspecified"

Elena reads only events whose `issuance_path` is `broker_report`, the mint broker's reports, since `grant_source` is set on those alone. It is also absent on events published before the field existed. Values may be added over time, so her script must tolerate unfamiliar ones.